**Questions and answers about the Sazabi connector for Claude**

*What kind of product is Sazabi?*
It is an AI-native observability and security platform, offered in the Claude marketplace with a connector that links it to Claude.

*What is the connector for?*
The marketplace listing says it lets users search production logs, investigate reliability and security issues, and get root causes without leaving Claude.

*Which tools does the connector expose?*
There are two, named `execute` and `search`. A tool here is an operation that the connector makes available for Claude to call.

*Can Claude see problems that are still unresolved?*
Yes. Through the connector, Claude can look up open issues and incidents, and it can retrieve the root-cause analysis that goes with them. Root-cause analysis is an account of the underlying reason that something went wrong.

*What parts of a Sazabi account can Claude explore?*
Three kinds of things are listed: the user's projects, dashboards and connected data sources.

*Where can Sazabi get its log data?*
By the listing's count, the platform connects to 80+ log sources. The ones it mentions by name are Vercel, AWS, GCP, Cloudflare, Supabase and OpenTelemetry.